Mercer Advisors describes itself as building "family offices aligned with client interests." In a statement on Anthropic's Claude for Financial Advisors page, the firm said Claude helps its teams work across clients' financial lives, "while judgment and accountability stay with the advisor." It compared its own focus with Anthropic's building of AI aligned with human values and said this shared obsession anchors the partnership.